**Ever since I set up our gateway in the Claude desktop app, the cloud environments have vanished from the environment selector and Remote Control is gone too. Did my install break?**

Your install is behaving as designed. The Claude desktop app reads its routing to an LLM gateway, a proxy your organization operates between Claude Code and the model provider, from its third-party inference configuration. While that gateway configuration is active, two things change. The environment selector stops offering Anthropic-hosted cloud environments, and Remote Control, the feature that pairs a live session with your claude.ai account, is unavailable. Both of the changes you noticed come from having the gateway configuration active.